**We send a task budget that one fallback model doesn't support. I remember that being a 400. Still true?**

That depends on your server-side fallback beta header on the Claude API. The 400 error is how `server-side-fallback-2026-06-01` treats unsupported `thinking`, effort, or task budget, and the fix there is to set the whole field on the `fallbacks` entry.

`server-side-fallback-2026-07-01` resolves `thinking`, `speed`, `output_config.effort`, and `output_config.task_budget` in three steps:

1. A value on the entry wins.
2. Without one, the request's value applies, provided the fallback model supports it.
3. Failing that, the fallback model's default applies and no error is raised.

Under the newer beta your task budget would give way to the model's default. An invalid value on a supported field still returns a 400.